**Briefing: the Intuit Developer plugin in the Claude marketplace**

Intuit Developer is a plugin in the Claude marketplace for developers who build QuickBooks integrations with the Intuit Developer Platform. Its marketplace page carries an "Add to Claude" link and describes four areas of work that the plugin covers:

1. It handles workspace and app setup.
2. It handles sandbox management.
3. It covers browser OAuth, meaning authorization that is completed in a web browser.
4. It generates verified QuickBooks API calls through the Intuit Developer Platform.

These four areas are the listing's own description of the plugin.

Under "What's included," the listing names two components. One is `build-quickbooks-app`, and the other is `connect-to-intuit-developer-platform`.

The component that carries the QuickBooks work is `build-quickbooks-app`. The listing describes it with the sentence "Build or integrate QuickBooks through Intuit Developer Platform." Among the uses that it gives are reading, creating and updating workspaces and apps, along with confirming them. Credentials and the identifier `properties_id` also fall under this component. So do redirect URIs, the addresses to which a browser returns after an OAuth authorization: the listing names both the registration of a redirect URI and the case in which there is a mismatch.

Workspace and app setup therefore appears twice in the listing, once in the plugin's overall summary and again, in more detail, among the uses of `build-quickbooks-app`.